**What does a tool call look like inside Claude's code?**

*When Claude writes Python that uses one of my tools, what is the actual syntax? Keyword arguments? Does it get an object back?*

In the Claude Cookbook's Programmatic Tool Calling (PTC) example, published November 24, 2025, claude-sonnet-4-6 called the tool as an async Python function. PTC is the Claude API feature that lets Claude's code call tools from the code execution environment. The function took a single dict of inputs, and the code parsed each result as JSON:

```python
budget_tasks = [
    get_custom_budget({'user_id': emp_id})
    for emp_id in exceeded_ids
]

budget_results = await asyncio.gather(*budget_tasks)

for i, emp_id in enumerate(exceeded_ids):
    budget_info = json.loads(budget_results[i])
```

The script imported `asyncio` and `json`, and wrapped this logic in `async def main():`.